Dashboards and alerts that count the error status in Claude Code's OpenTelemetry data should be checked after an update to version 2.1.346, according to the Claude Code changelog. The reason is that failed turns now carry the status error. In that same release, the spans gained three kinds of information: request settings, tool names and `error.type`.